# Design note: asking for input from a multi-instance MCP server

**Context.** Our Model Context Protocol (MCP) server runs as several instances and follows the 2026-07-28 specification. Some `tools/call` handlers need more information from the user before they can finish.

**Decision.** We use Multi Round-Trip Requests (MRTR), in which the server responds that it needs input and the client retries the original request with that input. MRTR is the standardized route for such requests, and it requires neither storage shared across instances nor stateful load balancing.

**What a handler returns.** When input is missing, the handler replies with an `InputRequiredResult`. It is a type of `Result`, sits in the JSON-RPC `result`, and has `resultType` set to `"input_required"`, which tells the client that the request cannot complete yet. Two optional fields accompany it:

- `inputRequests` is an `InputRequests` map of what the client has to fulfill. The server assigns each key as a string identifier. Each value is a request object with a `method` and `params`, for example an `ElicitRequest`, a `CreateMessageRequest` or a `ListRootsRequest`.
- `requestState` is a string that only the server understands.

**Where context lives.** The handler encodes whatever context it needs into `requestState`, and the client echoes the string back when it retries. The instance that processes the retry therefore needs nothing beyond what the retry request contains.

```json
{
  "jsonrpc": "2.0",
  "id": 1,
  "result": {
    "resultType": "input_required",
    "requestState": "AEAD-protected blob"
  }
}
```

**Consequence for clients.** They must treat `requestState` as opaque. Inspecting, parsing or changing it is forbidden by a MUST NOT, and so is making assumptions about its contents.